Linking an Okta service app to an Anthropic service account, in Claude API Workload Identity Federation, starts from the app's Client ID, because Okta writes it into the token's `sub` claim. In the JSON below, that ID goes in `subject_prefix`, beside the audience `https://api.anthropic.com`.

```json
{
  "name": "okta-pipeline",
  "issuer_id": "fdis_...",
  "match": {
    "subject_prefix": "0oa1b2c3d4e5f6g7h8i9",
    "audience": "https://api.anthropic.com"
  },
  "target": { "type": "service_account", "service_account_id": "svac_..." },
  "workspace_id": "wrkspc_...",
  "oauth_scope": "workspace:developer",
  "token_lifetime_seconds": 600
}
```

Anthropic calls this resource a federation rule.